Picture two Claude Haiku 5.5 requests on the Claude API. The first supplies a `get_weather` tool, and the second supplies no tools at all. The first carries 286 extra tokens for the automatically added prompt that enables tool use, while the second carries 0, even though the two share one setting. That setting is a tool choice of `none`: it uses no additional system prompt tokens when `tools` is left out, and the model's usual count applies once one tool or more is provided.